**To parallelize the 900-question run, I'll need one Anthropic client per thread and my own rate-limit backoff, right?**

Neither is needed. To scale the Claude Cookbook's agentic search harness, wrap `sample()`, the function that runs the agent on one question, in a `concurrent.futures.ThreadPoolExecutor`. The Anthropic Python client is thread-safe, and the SDK's built-in retry already covers 429 and 529 errors; the notebook sets `max_retries=20` on the client. At concurrency 50, DeepSearchQA-900 finishes in roughly 2 hours. One thing retries won't fix is server-tool throttling, which appears as a `too_many_requests` tool-result error inside a 200 response. Lower the concurrency if you see it, or contact Anthropic support for higher tool rate limits. Wrapping each `sample()` call in try/except keeps one failure from aborting the run.